To keep things tidy, a backend developer named Ravi plans to have one address at his startup do two jobs for Claude: receive Claude's requests as a gateway, and serve as the place where Claude presents its token to the company's authorization server. He has already connected it as a gateway.

Claude Tag's **Federated agent access** doesn't allow that. Within an organization, an address is either a gateway or a token endpoint, not both. If the gateway is connected in one of the organization's bundles, the **Connect an authorization server** dialog answers: "That address is already connected as a gateway. Enter your authorization server's own addresses, or remove the gateway first." The reason is that a token sent to the gateway could be replayed to the server as a grant. Ravi enters the server's own addresses instead, or removes the gateway first.